**Worked example: two prompts under Claude Enterprise inference hooks**

Consider a Claude Enterprise organization that uses inference hooks, a security feature that holds a prompt until an outside check has answered. Inference here means the model's processing of a prompt.

**Setup.** One of the organization's Owners opens the Inference hooks admin page, found under Data and privacy, and switches on "Enforce verdicts". A Primary Owner could have done the configuration instead, since Owners and Primary Owners are the roles that configure the feature. In this organization a security vendor runs the AI security server, although the organization could also run the server itself.

**First prompt.** An employee submits a prompt that the hook governs. The prompt goes to the vendor's AI security server, and inference waits for a verdict of allow or deny. The server answers allow, and inference can then start.

**Second prompt.** Another employee submits a governed prompt, which travels to the same server. This time the verdict is deny. The model never receives the request. The employee sees the reason that the vendor's server supplied with the denial.

**Pacing.** The Owner also had ways to control how fast enforcement arrived. Inference hooks include role exclusions, shadow mode and a rollout percentage, and Anthropic describes these as the means for an organization to turn enforcement on at its own pace.